**The worked example in the variant manifest contract**

The worked example in the claude-for-manufacturing plugin's variant manifest contract is sample data for a bracket study. Its failed variant (V-005) and skipped variant (V-006) remain in the manifest with `document_ref: null`, empty `properties: {}` and an explanatory `status_detail`. An excerpt of V-005:

```yaml
- variant_id: V-005
  parameter_values: { wall_thickness: 5.0, rib_count: 4 }
  status: regeneration_failed
  status_detail: "Rib fillets self-intersect at 5.0 mm wall with 4 ribs; feature Fillet3 failed to rebuild."
  document_ref: null
  properties: {}
```

The `trade-study-report` skill must report such rows as unevaluated options. Scoring them at zero would rank them best on any lower-is-better mass criterion.